**Can I trim the tool list and soften the system prompt when retrying a refused Claude call with its credit token?**

*I figured only `messages` gets compared.*

The comparison is much wider. To redeem a token in the fallback credit beta, the retry must match the refused request on `system`, `messages`, `tools`, `tool_choice`, `thinking`, `cache_control`, `output_config`, `mcp_servers`, `context_management` and `container`. Both of your edits break the match. Limited exceptions exist only for `thinking`, `output_config.effort` and `output_config.task_budget`.

You're free to change `model`, `max_tokens`, `stop_sequences`, `stream`, `metadata` and `service_tier`. One edit is mandatory: remove `fallbacks` if the first request had it. The Claude API compares parsed requests, so key order and whitespace in your JSON have no effect.